**Which kind of session is this tab?**

Mei returns from lunch to six terminal tabs, each showing a Claude Code conversation. She can't remember which ones she started normally and which are jobs that keep running without a terminal attached.

Running `/status` in a conversation settles it. Claude Code v2.1.221 added a `Session kind` row to that command's output, with three possible values:

- `background job · attached` for a background session with a terminal attached
- `background job · unattended` for a background session with no terminal attached
- `interactive` for any other session

Background sessions are the full conversations managed in agent view, the research-preview screen opened with `claude agents`. Before v2.1.221, `/status` did not report the session kind at all, so Mei needs that release or a later one to see the row.